**An interrupt lands just after a run finishes**

Here is a sequence from Claude Managed Agents (beta): a dynamic workflow run ends, the client interrupts, and the session goes idle. Because a run closed since the previous counted idle and the client provoked this one, it can't be taken as completion. Client-caused idles in that position are passed over in favor of the next, and for interrupts the next valid idle comes only after a fresh `user.message` or `user.define_outcome`. Had no run ended in between, ordinary idle handling would apply.